A pharmacology lecturer wants to show students every link between a promising phase 2 result and a forecast of phase 3 success, without skipping steps.

The Clinical Trial Forecast skill in anthropics/life-sciences sets out such a chain. Its sim_finalize prompt tells Claude to cover the whole of it in `flow.json`, the ordered list of simulation stages. The chain opens with epistemic draws: the phase 2 estimate and its sampling error, winner's-curse/shrinkage, phase 2→3 retention/attenuation, the control-arm rate, co-primary translation and correlation, the between-trial shock, and population/regimen penalties. Next comes the trial realisation, meaning arm sizes, responders, dropout/imputation and the co-primary joint draw. The analysis follows, with the test, alpha, multiplicity and success rule. The chain closes with program-level combination, operational failure modes and the outputs.